**Q: I'm adding credential handling to Anthropic's TypeScript SDK and keep second-guessing which error class to throw. Is there a convention for auth failures?**

There is, and the CLAUDE.md contributor guide in anthropics/anthropic-sdk-typescript sets it out by the kind of failure:

- Credentials, a workspace ID, or a project that can't be resolved from the options and the environment throw `AnthropicError`.
- A token exchange that the token endpoint refuses throws `WorkloadIdentityError`.
- A token exchange that loses its connection throws `APIConnectionError`, like any other request.

So the two ways a token exchange can fail have different types. A refusal from the endpoint gets the dedicated `WorkloadIdentityError`, while a dropped connection is treated as an ordinary connection failure.